# Version note: mod drawing in Claude Code before v2.1.307 and v2.1.323

A mod draws in Claude Code by returning a tree of elements from a `ui.render` hook for a render site such as `Pane` or `AbovePrompt`. Two behaviors depend on the release, so check the version before diagnosing a drawing problem.

## What `refused:` means

From v2.1.307, `ui.render (<site>) refused:` means the tree at that site exceeds a size limit. The debug log line `ui.render (<site>): the chain settled on a tree that does not validate` means the same. The hooks drawing there need to return smaller trees, and a transcript line beginning with `hooks` says that several loaded mods hook that site, so each tree needs checking.

Before v2.1.307, the `refused:` line was broader. It reported any tree that didn't validate, at any site, and for `Pane` and `AbovePrompt` it ended with `; the engine drew its own`. On those releases, fix whatever the reason names.

## Who owns the band

Before v2.1.323, the band above the prompt was one drawing shared by all mods. A mod that ran earlier replaced a later mod's drawing if its tree left out the result of `next(e)`. Updating Claude Code is one remedy. The other was for the earlier mod's author to place the result of `await next(e)` among the children of a `Box`.

That `Box`, and every `Box` enclosing it, had to go without these props for the tree to stay valid: `width`, `height`, `minWidth`, `minHeight`, `position`, `top`, `left`, `right`, `bottom`, `display` and `overflow`.